**Decision Guide: Matching a Situation to One of Anthropic's Claude Cowork Patterns**

In "How teams at Anthropic use Claude Cowork," Anthropic describes finance (data-heavy), legal (document-heavy), sales (relationship-heavy) and product (cross-functional) teams that each picked a specific pain point, built a plugin and iterated, climbing the same five adoption levels on different work. Each situation below is paired with the team that faced it.

**The process is already written down.** Look at legal, which the guide calls Anthropic's clearest example of skipping rungs on the adoption ladder. With its process recorded in memos and frameworks, the team got to a department plugin in a single afternoon.

**People need data but don't know SQL.** Look at finance and strategy. Its company-wide data skill, which the guide labels the "true unlock," can be installed by anyone at Anthropic. Because it knows the schema, naming conventions and table quirks, a product or sales manager can query the warehouse without knowing which table holds the number.

**An automation has yet to earn trust.** Look at the sales rep whose skill fills in Salesforce opportunities after calls, including every required field, the description, use cases, notes and next steps. He validated every update at first and dropped validation only once enough manual checks showed Claude was getting it right. The guide calls the shift from supervised to scheduled runs the Level 2 to Level 3 move and says it saves hours per week.

**The work needs context from several functions.** Look at product management. The guide says missing organizational context had kept Claude from helping with strategy, roadmaps and product requirements documents (PRDs). Product managers now stack the productivity, data, sales and product plugins in the same session, which the guide calls their biggest unlock.